More than 20 GB of data, or more than 5,000,000 files, is too much for an export from Claude Desktop on third-party (3P): some files are left out, or the export stops. Exporting is also ruled out if the app won't open on the old device or if organization policies forbid saving conversations and files to a zip file. Setting `allowedOrganizationUuids` under the `claudeAiImport` setting closes the other end by turning off import from a file. Under any of these conditions, the administrator moves the user's data to the new device with a copy of its folders.